Holding a cron schedule, picking it up again and ending it permanently are the lifecycle changes available for an agent that Claude Managed Agents (beta) runs through a scheduled deployment. An application learns of each change by webhook rather than by polling, and the relevant event types are listed as Deployment events. In the Python SDK, holding the schedule is `client.beta.deployments.pause(deployment.id)`, picking it up again is `client.beta.deployments.unpause(deployment.id)`, and ending it is `client.beta.deployments.archive(deployment.id)`, where `deployment` is the deployment that was created earlier.